Turning an organization's whole IP allowlist on or off shows up in the Compliance API feed (`GET /v1/compliance/activities`) as an `org_ip_restriction_updated` activity. The resulting state is a boolean, true for on and false for off. A missing value should not be read as "off": updates that left the allowlist's on/off state alone omit it, and so do activities older than the field. That optional boolean is named `ip_allowlist_enabled`.